**Q: Cyber Verification Program: compatible with Enterprise Frontier Safeguards? What about Legacy ZDR?**

The answer differs between the two. With Enterprise Frontier Safeguards (EFS), you can use the Cyber Verification Program, though only on some platforms, so confirm that yours is among them. EFS is the beta Zero Data Retention (ZDR) offering for eligible organizations that use Claude's most capable models, with Sealed Safety Data written to customer-owned storage.

Legacy ZDR carries an extra requirement. To use the Cyber Verification Program there, you need a data retention exemption, and that exemption has to cover the program specifically.